In Anthropic's claude-for-legal repository, the AI Governance plugin's `reg-gap-analysis` skill attaches an "Effort to close" field to each requirement it diffs against a company's current practice. The field describes the kind of work needed to fix a regulatory gap and offers six values:

```markdown
**Effort to close:** [Policy update only | Process change | Product/system change |
New assessment required | Vendor renegotiation | Registration / filing]
```

The field appears in the Step 3 entry written for each requirement.